How can a retry be charged as if the fallback model had hosted the conversation all along? On the Claude Messages API, a value travels from the refusal to the next request. Read it from `stop_details.fallback_credit_token` in the refused response, when one is present, and supply it as the retry's `fallback_credit_token` parameter. That same value can also let the second model complete a half-written reply. This exchange is fallback credit, available in beta when both requests send `fallback-credit-2026-07-01`.